**What `workflows.enabled` protects during a move to 0.20.0**

Set `workflows.enabled` to `false` when you upgrade self-hosted Claude Managed Agents from 0.18.0, and leave it that way until you're sure you'll keep 0.20.0. The setting controls dynamic workflows, which are on by default in 0.20.0. As a server setting, it goes under `server.config` in the server values file on Kubernetes, or in `compose.config.yaml` on Docker Compose. Edit only the new release's files. Once any workflow has run, restoring a backup is the only way to roll back, and later writes are lost.